**Calling Remove RBAC Group Member with curl**

The Claude API's beta Remove RBAC Group Member endpoint removes a User from an RBAC Group and can be called with curl:

```bash
curl https://api.anthropic.com/v1/organizations/rbac_groups/$RBAC_GROUP_ID/members/$USER_ID \
    -X DELETE \
    -H 'anthropic-version: 2026-10-21' \
    -H "Authorization: Bearer $ANTHROPIC_API_KEY"
```

`$RBAC_GROUP_ID` and `$USER_ID` fill the two path parameters, and `-X DELETE` sets the method. The API key travels as a Bearer token in the `Authorization` header. Claude Enterprise organizations alone can use the endpoint, and groups of source type `"scim"` (provisioned by an identity provider) cannot be modified via the API.